**What does the HCL look like for managing workspace members and agents from the same Terraform root?**

Use two provider blocks, which works on the Claude API when the workspace already exists. With the Anthropic provider (beta), the aliased block names the organization-level profile:

```hcl
provider "anthropic" {
  organization_id = var.organization_id
}

provider "anthropic" {
  alias           = "admin"
  organization_id = var.organization_id
  profile         = "admin"
}

resource "anthropic_workspace_member" "dev" {
  provider = anthropic.admin
  # other arguments: see the Terraform Registry page
}
```

Set `provider = anthropic.admin` on every organization resource and every organization data source. Managed Agents resources such as `anthropic_beta_agent` stay on the unaliased block. At a terminal that block uses the active `ant` profile, which must be a workspace login. `admin` here is a profile created with the `org:admin` scope.